**Q: Let me check my understanding. The Zoom Probe SDK only tests whether someone's setup is ready, and it doesn't actually put them into the call. Right?**

That's right. According to the probe-sdk skill in the partner-built Zoom plugin for Claude, the Zoom Probe SDK is for client-side diagnostics and readiness scoring. It assesses device, network and browser capability. The skill's routing guardrail says to use it for those needs, "not meeting/session join." When a user needs embedded meeting flows, the skill routes to the plugin's meeting-sdk skill, and when a user needs custom real-time session UX, it routes to the video-sdk skill.